**Our Claude API telemetry destination has five short headers, nowhere near 16 KB. A colleague says I still can't rotate just one of them. Why not?**

Your colleague is right, because of how stored values are counted. After an update through `POST /v1/organizations/telemetry_destinations/{destination_id}`, the header set must stay within the same limits as on create. When the request sets a header value, every stored value that it doesn't set counts as 4,096 bytes toward the 16,384-byte limit, since you can't read its real length. Four untouched headers therefore use the entire limit.

So to change one header on a destination with four or more other headers, send the others' values again in the same request. Include `endpoint_url` as well, which setting a header value requires; the current URL is accepted.